Students using a debate-practice site can type opening statements of any length. The site's builder wants a small meter under the text box showing the statement's size in tokens before it is submitted to Claude, and he has been multiplying word counts by a guessed factor.

Token counting in the Anthropic Python SDK replaces the guess. Call `client.messages.count_tokens()` with a `model` and a `messages` list, then read `input_tokens` on the object that comes back:

```python
from anthropic import Anthropic

client = Anthropic()
count = client.messages.count_tokens(
    model="claude-opus-5-6",
    messages=[{"role": "user", "content": "Hello, world"}],
)
print(count.input_tokens)  # 10
```

In Anthropic's documented example, "Hello, world" with `claude-opus-5-6` prints `10`. For the meter, the student's draft goes in `content`. Exact usage for a request that was actually made is found on that response's `usage` property.